"A complete guide to building skills for Claude," which Anthropic published on January 29, 2026, is intended for four audiences. They are developers who want Claude to follow specific workflows consistently, MCP connector builders adding workflow knowledge to their integrations, power users automating repeatable tasks, and teams looking to standardize how Claude works across their organization. The guide's subject, skills, lets users teach Claude workflows once and have them applied consistently.